`projectsEnabled`, the Claude Desktop on 3P managed-configuration key that allows projects, does not stop all project work when it is off. A task open in a project keeps working. On the user's own computer, the chat that starts a project's tasks takes no messages. A scheduled task in a project keeps running, even if the project was paused. Stopping all scheduled tasks takes a different key: `scheduledTasksEnabled` must be turned off.